**cold-start-interview (Corporate Legal plugin)**

cold-start-interview is a component of the Corporate Legal plugin in the Claude marketplace. Per the plugin's listing, it runs a house cold-start interview, which covers a request list and a prior memo. With the `--new-deal` flag it gathers deal-specific context instead. The component is modular and identifies which practice areas apply, such as M&A (mergers and acquisitions), Board & Secretary, Public Company and Entity Management.